**Q: I maintain a few MCP servers and I'm tired of publishing from my laptop. Does listing them in the MCP Registry have to be a manual job?**

No. Publishing an MCP server to the MCP Registry can be automated with GitHub Actions, so it doesn't have to run from your own machine.

For comparison, the manual flow uses the official `mcp-publisher` CLI tool. You create `server.json`, the file that holds your server's metadata, then authenticate and publish:

```bash
mcp-publisher init
mcp-publisher login github
mcp-publisher publish
```

GitHub Actions is the route for automating that publishing work. Keep in mind that the MCP Registry is in preview, so breaking changes or data resets may occur before general availability.